The product manager for a garden-center shopping assistant wants to look around the team's Claude setup in a browser. Her role has `AnthropicReadOnlyAccess`, yet the Claude Console will not open for her.

Opening the Claude Console on Claude Platform on AWS requires an IAM action of its own, `AssumeConsole`, and the read-only policy grants just `Get*`, `List*` and `CallWithBearerToken`. There are three ways to obtain it:

- `AnthropicFullAccess` allows it through `aws-external-anthropic:*`.
- `AnthropicLimitedAccess` allows it only under a condition, described in that policy's entry in the AWS Managed Policy Reference.
- A custom policy can grant `aws-external-anthropic:AssumeConsole`.

The developer picks the custom policy to avoid handing over full access. `AssumeConsole` does not bind to a workspace ARN, so a statement scoped to one workspace does not grant it, and a role limited to one workspace should not have it.